An organization that wants every user-submitted Claude Cowork skill or plugin approved before it enters the library chooses "Requires review"; approvals happen under Requests, by an owner or someone whose role has Libraries at "Can manage". Blocking user submissions while owners keep adding items directly calls for "Off", and allowing publication with no review calls for "Open". These are the three values of the org-level "Publishing" setting, located by searching for that word in Organization settings. Enterprise admins shouldn't assume a value, because the default that applies when nobody has chosen one varies by organization.